An indie game studio is adding a panel to its internal dashboard that shows what its Claude coding agent has been given to work with. Some items are uploaded level files and others are code repositories.

Claude Managed Agents calls these items session resources. The Anthropic Java SDK lists them with the beta call `client.beta().sessions().resources().list(session.id())`. Entries in `.data()` form a discriminated union, meaning that each entry holds one of several types, so the code tests the type and unwraps it before reading fields:

```java
var listed = client.beta().sessions().resources().list(session.id());
for (var entry : listed.data()) {
    if (entry.isFile()) {
        var fileResource = entry.asFile();
        System.out.println(fileResource.id() + " " + fileResource._type());
    } else if (entry.isGitHubRepository()) {
        var repoResource = entry.asGitHubRepository();
        System.out.println(repoResource.id() + " " + repoResource._type());
    }
}
```

Both `id()` and `_type()` are read from the unwrapped variant.